Roughly 117 MiB is the largest backlog of unread frames that a decider, the process that rules on each proxied request, is allowed to leave. Past that amount it is treated as dead, which leads to 503 for pending requests and the proxy's exit. The threshold covers frames already written to the decider and belongs to `srt-proxy`, the mode of Anthropic's Sandbox Runtime that runs the HTTP proxy alone.